**What's a reliable way to pull a finished subagent's ID out of the stream in Python? The tool result content isn't always a list.**

Normalize the content first, then search it with a regular expression. In the Python Claude Agent SDK, the Agent tool result of a completed subagent includes the text `agentId: <id>`. Check each `ToolResultBlock` in a message's `content`, and wrap `block.content` when it isn't a list:

```python
import re
from claude_agent_sdk import ToolResultBlock

def extract_agent_id(block: ToolResultBlock) -> str | None:
    parts = block.content if isinstance(block.content, list) else [{"text": block.content}]
    for part in parts:
        if match := re.search(r"agentId:\s*([\w-]+)", part.get("text") or ""):
            return match.group(1)
    return None
```

Handle a `None` return, since the built-in `Explore` and `Plan` agents can leave the ID out of that text.